Handover notes at a wedding-planning startup have four blank lines: which bucket a client connected, in which region, locked with which key, and from which revision of the setup. The engineer who helped that client has moved to another team.

All four answers are outputs of the Terraform setup file for a customer-held Amazon S3 bucket under Enterprise Frontier Safeguards (EFS) on Claude Platform. Alongside the role ARNs, the file returns:

| Output | Value |
|---|---|
| `BucketName` | the bucket |
| `BucketRegion` | the region of the bucket and the key |
| `KeyArn` | the KMS key that encrypts the bucket |
| `TemplateVersion` | the version of the file |

One region output covers both resources, so the notes need no separate line for the key's region. The client reads these values from its own apply of the file supplied by the **Connect storage** dialog box; the published copy exists for review only.